A company hiring abroad still needs its Legal, Finance and HR teams to do their own jobs. What can be added around them is a map of the terrain, a drafted set of questions for each stakeholder, a briefing request leading outside counsel through country-specific issues, and a tracker that carries the project from one session to the next. Supplying those, without displacing any function, is the job of `international-expansion`, a skill in Anthropic's employment-legal plugin (claude-for-legal on GitHub).